**Q: Reading Anthropic's Python orchestration-mode sample, I noticed `timeout=` on every subagent call. What's it protecting against?**

It protects against a dropped connection holding up everything else. The Claude API orchestration-mode example splits a large task into subtasks and runs each as a parallel subagent with its own agent loop. A per-request timeout bounds each API call, so a lost connection degrades that one subagent instead of stalling the whole run.

```python
REQUEST_TIMEOUT_SECONDS = 600

# passed to client.messages.stream in run_subagent:
timeout=REQUEST_TIMEOUT_SECONDS,
```

The limit applies to each request, not to the subagent's entire multi-turn loop. It is also separate from `BASH_TIMEOUT_SECONDS = 60`, which bounds the local shell commands that the bash tool runs.